**Preparing an agent to call `https://mcp.example.com/tickets`**

To let an agent use a protected server such as `https://mcp.example.com/tickets`, put that exact URL and the server's toolset in the agent's definition. A session-level declaration is the wrong place, and the entry carries no `auth` field. The authorization server then has to allow the agent's ID and the IDs of subagents that call the server, tied to this MCP server and a scope such as `tickets:read`. Each calling agent needs the same treatment. With that done, the developer creates the `wag` credential for workload authorization grants, a beta of self-hosted Claude Managed Agents.